**Giving multi-session agents a consistent memory layout**

When a project spans many agent sessions, each session may organize its saved notes differently unless a structure already exists. One remedy is to spend the very first session only on preparation, creating a progress log, a feature checklist and pointers to any setup scripts in the `/memories` directory. Real work starts afterward, and every later session recovers its state by first reading those files. For agents using the memory tool in the Claude API, this pre-seeding approach is called the initializer-session pattern.